**Q: I'm a paralegal gathering material for a trademark triage. How does the ip-legal skill rate a mark's strength, and what counts as evidence of intent or real confusion?**

The `infringement-triage` skill in Anthropic's claude-for-legal repository grades the strength of the senior mark, the one whose owner says it is being taken, in five categories: fanciful, arbitrary, suggestive, descriptive with secondary meaning, or generic. For intent, it looks for evidence of copying, knock-off trade dress or a near-miss mark. For actual confusion, it asks for any evidence available and names surveys, misdirected inquiries and social media as examples. Strength, intent and actual confusion are three of the factors Claude walks under the applicable circuit's confusion test, flagging which way each one cuts.